**New to Zoom Commerce here. Which permissions let a partner integration look up accounts, create customer accounts and add contacts?**

Zoom Commerce account management uses three granular OAuth scopes, as listed in the reference of the Zoom plugin in Anthropic's knowledge-work-plugins repository. The read scope, `zoom_commerce:read:account:admin`, serves two endpoints: listing all accounts associated with a Zoom Partner/Sub-Reseller by account type, and getting account details for a partner, subreseller or end customer. Creating an end customer account uses `zoom_commerce:write:sub_account:admin`, which names `sub_account` rather than `account`. Adding contacts to an existing end customer or to your own account uses `zoom_commerce:update:account:admin`.